Claude for Government, Anthropic's FedRAMP High authorized product, is obtained by request. A government organization fills in Anthropic's Contact Sales form and selects "Government & Public Sector" as its industry. For more detail on the product or on getting started, Anthropic points organizations to the Claude for Government administrator guide or to its Sales team.